**Can I copy a colleague's STS issuer URL into my Claude federation issuer?**

*A teammate already registered AWS with Claude Workload Identity Federation from a different AWS account. I figured the issuer URL is a shared AWS address, so I can paste theirs. Right?*

That won't match your account. The STS issuer URL is unique to each AWS account and looks like `https://<uuid>.tokens.sts.global.api.aws`. Once outbound web identity federation is enabled in your account, the AWS console shows your value in the **Get Token Issuer URL** field on the **IAM > Account settings** page. You can also fetch it with Python and boto3:

```bash
python3 -c "import boto3; print(boto3.client('iam').get_outbound_web_identity_federation_info())"
```

Register that URL as the federation issuer for your Anthropic organization.